**Q: How do I check ahead of time whether a Claude model lets me switch thinking off?**

Query the Models API and look at `thinking.types.disabled` inside the model's `capabilities` object. It tells you whether the model accepts `thinking: {type: "disabled"}`, the setting that turns thinking off.

When `supported` is `false`, the model rejects `"disabled"` with a 400 error. On a model that doesn't support thinking at all, `supported` is `true`, so don't read `true` as evidence that the model can think.

A `true` value isn't a guarantee of success either. The Claude API can refuse a `"disabled"` request for some other reason, such as an effort level that the model doesn't allow with thinking off.